`CLAUDE_CODE_AWS_CHAIN_RESOLVE_TIMEOUT_MS` sets how many milliseconds Claude Code waits for the AWS default credential provider chain to produce credentials. The default is `60000`, and when the time runs out the request fails with `AWS default-chain credential resolve timed out`. The environment variable applies on Amazon Bedrock, Claude Platform on AWS and the Mantle endpoint, and requires Claude Code v2.1.207 or later. Raise it when a step in the chain legitimately needs longer, such as browser-based SSO sign-in with MFA through a wrapper like `aws-vault`.

```bash
export CLAUDE_CODE_AWS_CHAIN_RESOLVE_TIMEOUT_MS=120000
claude
```